# Lab exercise: one streamed greeting, three views

**Goal.** Send the word "Hello" to Claude Opus 5.6 through the Claude Messages API and compare streaming in the `ant` CLI, in the Anthropic Python SDK and on the wire.

**Part 1: the request setting.** Creating a Message with `"stream": true` tells the API to send the response piece by piece. The transport is server-sent events (SSE), in which each event pairs a named type with JSON data.

**Part 2: the command line.** Run the following command. The `--stream` flag turns streaming on.

```bash
ant messages create --stream \
  --model claude-opus-5-6 \
  --max-tokens 1024 \
  --message '{role: user, content: "Hello"}'
```

**Part 3: Python.** Save and run this script. `client.messages.stream` is used as a context manager, and `stream.text_stream` yields the text as it arrives.

```python
import anthropic

client = anthropic.Anthropic()

with client.messages.stream(
    max_tokens=1024,
    messages=[{"role": "user", "content": "Hello"}],
    model="claude-opus-5-6",
) as stream:
    for text in stream.text_stream:
        print(text, end="", flush=True)
```

The arguments `end=""` and `flush=True` keep the fragments on one line and print each one immediately.

**Part 4: the underlying event.** Text travels in events of type `content_block_delta`. The nested `delta` has the type `text_delta`, and its `text` field holds the fragment:

```json
{
  "type": "content_block_delta",
  "index": 0,
  "delta": { "type": "text_delta", "text": "Hello frien" }
}
```

**Check your understanding.**

1. Does a text fragment always end at a word boundary? No. The sample stops partway through a word, so fragments are joined without added spaces.
2. Which field distinguishes text from other kinds of content delta? The `type` inside `delta` does, because the outer `type` is `content_block_delta` for all of them.